Real-world practice scenarios, such as professional role plays, can be generated dynamically inside a Claude conversation and grounded in verified learning material. That claim comes from the Claude marketplace listing for the Coursera connector, which presents scenario generation as the way the connector extends past simple search of an organization's Coursera catalog and into active learning.